**Prompt caching and earlier thinking on the Claude API**

*Long chats on the Claude API keep recharging us for reasoning from previous turns. Does prompt caching help with that, or does it just cover ordinary messages?*

It covers the thinking as well. Thinking blocks, which hold Claude's reasoning, are billed as input when they stay in the context from earlier turns. With prompt caching on the conversation, those earlier turns are charged at the cache read rate, thinking included. That rate differs by model, so look up the price for the one you call. There is one condition to respect: leave your thinking settings unchanged from request to request so the cache continues to match.